If worker LLMs finish their subtasks one after another, the waiting time adds up with every worker. Running those calls in parallel, through Python's asyncio or through thread pools, is the suggested route to better performance. The advice concerns the "Orchestrator workers" example in the Claude Cookbook, published December 19, 2024, in which a central orchestrator LLM delegates subtasks. As written, that example uses sequential processing and calls only a single worker at any moment.